Gustavo, a hobbyist building a home weather station, opens a fresh terminal, which starts in his home folder, and runs `claude rc`. Claude Code stops with an error about workspace trust, and he is looking for a way to make the trust stick there.

Trust in the home directory is never saved. Claude Code 2.1.214 (July 18, 2026) improved the `claude rc` workspace-trust error in the home directory to say exactly that and to suggest running from a project directory. The fix for Gustavo is to change into his project's folder first:

```
cd ~/weather-station
claude rc
```

If his error message lacks this explanation, `claude --version` will show whether his installation is older than 2.1.214.